**First time touching Claude Managed Agents, and I already made an environment. How many curl requests until a code reviewer is set up on my repo?**

Two, in this order, both sent with the `anthropic-beta: managed-agents-2026-04-01` header. Request one is `POST /v1/agents`, carrying the `model` (for instance `claude-opus-5-6`), the `system` prompt and the `tools`; it returns an agent ID. Request two is `POST /v1/sessions`, whose body points at that agent and mounts the repo:

```json
{
  "agent": { "type": "agent", "id": "agent_abc123", "version": 1 },
  "environment_id": "env_abc123",
  "async_tools": { "type": "enabled" },
  "title": "Code review session",
  "resources": [
    {
      "type": "github_repository",
      "url": "https://github.com/owner/repo",
      "mount_path": "/workspace/repo",
      "authorization_token": "ghp_...",
      "checkout": { "type": "branch", "name": "feature-branch" }
    }
  ]
}
```

The order can't be reversed, since a session needs an agent that already exists. Afterward, you give it work by posting a `user.message` event to `/v1/sessions/$SESSION_ID/events`.